**Q: Claude needs to call a third-party service from my cloud session. Where am I supposed to put the API key?**

In an Anthropic-hosted Claude Code cloud environment, store it as a network secret. You add the key to the environment once and list the hosts it belongs to, and the agent proxy then attaches it to requests going to those hosts. This is the route for API keys and tokens for services that Claude calls.

Not every key can be handled that way. One that the agent proxy can't attach stays in an environment variable instead. Keep in mind that anyone who uses the environment can read its environment variables.